Mythos support in the compaction and preserved thinking beta is confined to three platforms. Claude Mythos 5.2 and Claude Mythos 5.1 are both listed under the Messages API on the Claude API, on Claude Models on Google Cloud (Google managed), and on Microsoft Foundry (hosted on Anthropic). The beta lets thinking blocks stay valid in turns kept after the API has summarized earlier messages. Amazon Bedrock, Claude Platform on AWS and Microsoft Foundry (hosted on Azure) list neither Mythos version for it.